# Questions and answers on ib-check-deck

**What is it?**
The `ib-check-deck` skill ("IB Deck Checker") belongs to the Pitch Agent plugin in Anthropic's `anthropics/financial-services` GitHub repository. It checks the quality of investment banking (IB) pitch decks and client-ready presentations on four counts: whether numbers agree across slides, whether data and narrative align, whether the language meets IB standards, and whether visuals and formatting pass quality control (QC).

**Which requests call for it?**
Any request to review, check, QC, proof or make a final pass on a deck, pitch or client materials qualifies. The skill lists "is this client-ready", "check my numbers", "what am I missing before I send this out" and "reconcile figures across slides" as examples.

**How are claims tested?**
Each is traced to its supporting data. "Declining margins" needs a chart that heads in that direction, and "#1 player" needs revenue and share figures that back it. The skill warns that such errors creep in quietly, as when a chart is edited on one slide and the narrative on another is forgotten. Plausibility is checked as well: in the skill's hypothetical case, $200M of revenue in a $100B market is a 0.2% share, so a claim to be #1 fails.

**What language gets flagged?**
Claude scans for contractions, exclamation points, casual phrasing ("a lot of", "pretty good"), vague quantifiers lacking numbers and inconsistent terms for the same concept. Replacement patterns are in `references/ib-terminology.md`.

**Can the visual check be skipped?**
The skill says no. Text extraction does not reveal overlaps, overflow or contrast issues, and an unsourced chart cannot be told from a sourced one in the text dump.